Ten minutes after submitting a large set of survey answers for Claude to summarize, Devon, a market researcher, notices that he uploaded last quarter's responses by mistake. He wants to stop the job while it is still running.

In the Claude API, Devon's submission is a Message Batch: a batch of Message creation requests sent with `POST /v1/messages/batches`. The endpoint that stops one is Cancel a Message Batch:

```
POST /v1/messages/batches/{message_batch_id}/cancel
```

He replaces `{message_batch_id}` with the identifier of the mistaken batch and sends the request with the `POST` method. Timing is the condition that matters. A Message Batch may be canceled any time before its processing ends, so Devon can cancel as long as the batch is still being processed. After cancellation is initiated, the batch enters a `canceling` state, and the system may still complete in-progress requests that cannot be interrupted.